Mei has already added tools and resources to her Python server for the Model Context Protocol (MCP). Now she wants to offer users a ready-made set of rewriting instructions and wonders whether that takes a different mechanism.

It takes a familiar one. Reusable instruction templates are called prompts in MCP, and in Python they follow a decorator pattern similar to the one for tools and resources. She puts `@mcp.prompt` above a function and passes it a `name` and a `description`:

```python
@mcp.prompt(
    name="format",
    description="Rewrites the contents of the document in Markdown format."
)
```

Here the prompt is called `format`, and the description says what it does. The function Mei writes beneath the decorator builds the instruction text and returns the list of messages that go to Claude.